Counting the rows of an organization's invite list can overstate how many invitations are still open, because the Claude Admin API returns accepted and expired invites alongside pending ones. The `status` on each row tells them apart, next to the `id` and `email`. Python code gets the rows from `client.organization.invites.list`, and it removes an invite by handing that invite's ID to `client.organization.invites.delete`.

```python
client = anthropic.Anthropic()

invites = client.organization.invites.list(limit=10)
for invite in invites:
    print(invite.status, invite.email, invite.id)

client.organization.invites.delete("invite_015gWxHNr6h6TdRPZTmuCGnn")
```